**What is the Chrome DevTools plugin I keep seeing in the Claude marketplace?**

Chrome DevTools, listed in the Claude marketplace under the identifier chrome-devtools-mcp, is a plugin that lets a coding agent control and inspect a live Chrome browser directly. Claude can act in the browser, for example by navigating to a page or filling in a form, and it can also examine what is happening there by reading console messages or looking at network requests. The marketplace listing also calls it Chrome DevTools MCP. To use it, you ask Claude to interact with your application while it is running in Chrome.